Before a hospitality group renews its vendor contracts, a developer is asked which generation of Claude's tunnel software sits behind the room-inventory connector. Nobody recorded a version.

For MCP tunnels in Claude Enterprise, the artifact names give it away. The research preview's Helm chart, chart 2, is named `mcp-tunnel`, and its proxy image is `mcp-proxy`. An install built from that chart and image comes from the research preview. The install name alone proves little, because `mcp-tunnel` is also the default name in Helm commands for current releases, so the developer checks the chart and the image.

The tunnel's page in **Organization settings > Tunnels** gives a second check. If it shows the banner "This is a beta tunnel", the tunnel can't be upgraded in place. It has to be replaced with a new tunnel, and the old install's chart must stay unchanged.